**What the next request must contain after Claude calls a tool**

For Claude to carry on after asking for a tool, the following request shows it both the call it made and what the tool returned, in that order. On the Claude Messages API, a hand-written Python loop does this by echoing `response.content` under the `assistant` role, placing the results under the `user` role, and sending an unchanged `tools` list. The trigger is the `tool_use` stop reason. This simple form lacks async tool support.

```python
if response.stop_reason == "tool_use":
    tool_results = execute_tools(response.content)  # application code
    messages.append({"role": "assistant", "content": response.content})
    messages.append({"role": "user", "content": tool_results})
    response = client.messages.create(
        model="claude-opus-5-6", max_tokens=1024, messages=messages, tools=tools
    )
```